**A refactor once changed our `max_tokens` without anyone noticing. How can a Rust test assert on what we send to Claude, rather than what comes back?**

Check the request that the mock recorded. `MockHttpClient`, the mock in the Anthropic Rust SDK (beta) that comes with the `test-util` Cargo feature, keeps the requests it receives. `api.last_request().json()` returns the JSON of the most recent one, and you can index it by field name:

```rust
let api = MockHttpClient::new();
api.push_message(Message::mock("Hi!"));

let message = api.client().messages().create(params).await?;
assert_eq!(api.last_request().json()["max_tokens"], 1024);
```

In this test, `params` was built with `.max_tokens(1024)`, so the assertion passes. If later code sends a different value, the assertion fails and flags the change.